A product manager at a small software company keeps her specs in one app, her team's bug tickets in another, and payment records in a third, and she wants to know whether Claude can reach any of them directly. Anthropic's October 31, 2025 article "What is Model Context Protocol?" lists Claude Connectors, which are integrations built on the Model Context Protocol (MCP), the open standard for how LLMs communicate with external systems. The list names Notion for workspace documentation, Linear for issue tracking, Stripe for payment data, Canva and Figma for design assistance, Hubspot for automating CRM tasks, and Sentry for error tracking, followed by "and many more." If her specs live in Notion, her tickets in Linear and her payments in Stripe, a connector exists for each, and she can add them from the available connectors in Claude.